# Worked example: preparing Linux hosts for Claude Desktop on 3P Code sessions

A team runs Claude Desktop on 3P against Amazon Bedrock with a named AWS profile. Three developers open Code sessions over SSH on two Linux build hosts. The administrator has set `inferenceBedrockProfile` to `claude-desktop`.

**Counting profiles.** A Code session over SSH to a Linux or macOS host signs in with that host's profile named `claude-desktop`. Each user needs it on each host, so three developers on two hosts make six profiles. With `claudeCodeProcessWrapperEnabled` turned on, a host's launcher leads.

**Scoping access.** The administrator grants these profiles inference access only. The reason is that Claude's own `aws` commands on the host also use the profile.

**Choosing the folder.** `inferenceBedrockAwsDir` says where the AWS config and credentials files live. No bearer token is set here, so an unset key means `~/.aws`. SSH sessions read from the same folder under the user's home folder on the host. Had the administrator picked a folder outside the home folder on the developers' computers, the SSH sessions would need a launcher.

**Laying out the files.** The config and credentials files are regular files, not links, and they have a folder to themselves. If a profile uses a `credential_process` program, the administrator installs it where the developer cannot write.

**A variation.** Suppose the administrator clears `inferenceBedrockProfile`. The SSH sessions then use the `default` profile, but never one from `~/.aws`. Leaving the files in `~/.aws` would therefore require a launcher as well.